**Q: I've worked with the Zoom Meeting SDK on Android for a while. Am I correct that the Zoom plugin's Android guide also drew on API reference pages such as `annotated.html` and `classes.html`?**

Correct. The Meeting SDK Android Guide in the partner-built Zoom plugin for Claude (GitHub repository anthropics/knowledge-work-plugins) says that its API reference snapshot includes class, interface and function maps. Those maps come from `index.html`, `annotated.html`, `classes.html`, `files.html` and the `functions*` pages, where the asterisk covers pages whose names begin with `functions`. The guide lists this API reference snapshot as one of three items in its validation snapshot. The other two are the crawled documentation paths, such as `get-started` and `integrate`, and the local package `zoom-sdk-android-6.7.5.37500`.